**Q: What does "BDFL" mean in MCP, and can anyone overrule the Core Maintainers?**

BDFL stands for Benevolent Dictator for Life, the common name for the Lead Maintainer role in the Model Context Protocol project. Lead Maintainers are the ones who can overrule the Core Maintainers: they hold final authority and may veto any decision made by Core Maintainers or by Maintainers.

They also appoint and remove Core Maintainers, and they are administrators on all of the project's infrastructure. Lead Maintainers are not a body set apart, since they are themselves part of the Core Maintainer group. The role comes with an expectation of openness as well: Lead Maintainers are expected to articulate their reasoning publicly.